**Using default AWS credentials for Claude on Bedrock in Go**

A Go program can call Claude on Amazon Bedrock with credentials from the default AWS credential provider chain by importing two packages: the main Anthropic SDK and its `bedrock` subpackage. With Claude Opus 4.6 or another model numbered 4.6 or lower, keep the SDK pinned to a version from before the `2026-10-21` API default, which these models don't support on Bedrock. The client option that connects to Bedrock is `bedrock.WithLoadDefaultConfig`:

```go
import (
	"context"
	"fmt"

	"github.com/anthropics/anthropic-sdk-go"
	"github.com/anthropics/anthropic-sdk-go/bedrock"
)
// ...
	client := anthropic.NewClient(
		bedrock.WithLoadDefaultConfig(context.Background()),
	)

	message, err := client.Messages.New(context.Background(), anthropic.MessageNewParams{
		Model:     "global.anthropic.claude-opus-4-6-v1",
		MaxTokens: 256,
		Messages: []anthropic.MessageParam{
			anthropic.NewUserMessage(anthropic.NewTextBlock("Hello, world")),
		},
	})
	if err != nil {
		panic(err)
	}
	fmt.Println(message.Content)
```